After updating a few packages on Monday, Gareth finds that his company's field-support app no longer builds cleanly for phones. The app uses React Native and the Zoom Video SDK, and he has changed none of his own code.

The Zoom plugin for Claude, published in the GitHub repository anthropics/knowledge-work-plugins, lists three checks for platform build and runtime issues in its React Native Video SDK troubleshooting guide:

1. Verify that the React Native version and the package version are compatible.
2. Reinstall pods and Gradle dependencies after package changes.
3. Validate the native bridge files and the linked binaries.

The second check fits Gareth's case most directly, since his trouble followed a package change. He should reinstall the pods and Gradle dependencies, confirm that his React Native and package versions work together, and then look over the native bridge files and linked binaries.